Class 5, case and whitespace, in the `data-consolidate` skill of Claude for Manufacturing covers join keys that fail to match because of trailing spaces and inconsistent capitalization. These usually come from a manual export or a hand-maintained sheet. The skill detects the class when rungs 1–2 of its normalization ladder, the numbered steps for reconciling key formats, produce a match. Its proposed fix is to trim and case-fold for comparison.